An import from `anthropic.types.beta` that fails after moving the `anthropic` Python SDK from 0.x to 1.x may be naming the old PDF block type, `BetaBase64PDFBlockParam`, which no longer exists. Nothing about the type's shape changed, so the surrounding code needs no restructuring. Swap each occurrence of the old name, in imports and elsewhere, for `BetaRequestDocumentBlockParam`.

```python
from anthropic.types.beta import BetaRequestDocumentBlockParam
```